**A coworker linked me the Claude API cost cookbook. I'm guessing it's a static article showing one fully optimized final config?**

It's neither static nor all-at-once. The Claude API cost optimization cookbook is a notebook you can run, and it introduces the levers from Anthropic's cost and intelligence guide one at a time. A lever here is any control that changes what a workload costs; the guide's list includes prompt caching, effort and model choice. Each step applies a lever to a working agent and then reports cost per task, so a change in the figure follows a single modification. Open it at platform.claude.com/cookbook/cost-optimization-cost-optimization.